**Q: I thought `allowed_tools` was the list of tools my agent has. Why is there also a `tools` option in the Claude Agent SDK?**

The two `ClaudeAgentOptions` settings answer different questions. `tools` decides which built-in tools exist for the agent at all. `allowed_tools` decides which tool calls run without a permission prompt. To make an agent read-only, restrict `tools`. The Claude Cookbook scheduled repository reviewer, written in Python, limits that list to `Read`, `Glob` and `Grep`, which leaves the reviewer with no write tool. It then uses `allowed_tools` to pre-approve calls, with `repo` as the absolute path of the repository under review:

```python
options = ClaudeAgentOptions(
    cwd=str(repo),
    tools=["Read", "Glob", "Grep"],
    allowed_tools=[f"Read(/{repo}/**)", "Glob", "Grep"],
    permission_mode="dontAsk",
)
```